**Checking whether a crawler comes from Anthropic**

A site owner who sees a crawler visiting and wonders whether it belongs to Anthropic can look at the source IP address of the requests. The address can be compared with the list of crawler IP addresses that Anthropic provides. A match indicates that the traffic originates from Anthropic, the company behind the ClaudeBot, Claude-User and Claude-SearchBot robots.